**Q: I've run a few software rollouts, so I assume the internal AI champions at a pharma company should just be the enthusiasts. Does Anthropic's guide agree?**

Only in part. Anthropic's Enterprise AI Transformation Guide for Life Sciences recommends identifying and empowering AI implementation champions at every level, beyond the AI steering committee, and early adopters who bring energy are just one of four types. The others are respected managers who influence their peers, technical experts who understand both legacy systems and AI, and thoughtful skeptics whose questions surface real risks. The guide also says what champions should receive: extra training, direct access to leadership, and recognition that makes their advocacy visible across the organization.